**Claude for Small Business: An Overview**

Claude for Small Business, listed in the Claude marketplace under the name Small Business, is a plugin made of pre-built workflows for owners of small companies. It provides 43 ready-to-run workflows for running the business and for growing it, and they operate inside the tools the owner already uses. An owner starts a job in one of two ways: by describing it in plain English or by running a command. Claude then does the work.

Control over money and customers stays with the owner through approval mode, the state in which every workflow begins. In approval mode Claude drafts and stages the work, and nothing sends, posts, or pays until the owner says so. Each step that touches money or customers therefore passes through the owner's approval. After an owner has come to trust a particular workflow, they can let it run on its own schedule.

Onboarding follows installation. The owner runs `/smb-onboard` or simply says "set me up," and Claude learns the business and helps connect the owner's tools.

Those tools are reached through connectors, the links between Claude and outside services. The plugin works with 37 partner connectors, among them Intuit QuickBooks, PayPal, HubSpot, Shopify, Salesforce, Gusto, Square, Stripe, Xero, Canva, Docusign, Google Workspace, Microsoft 365, Slack, and Zapier. Connectors are not a strict prerequisite: an owner who has none can upload a spreadsheet or statement, and most of the workflows still run.